# Worked Example: A Sales Agent's Morning with Supersei CRM

This example follows a sales agent using Supersei CRM, the Claude marketplace connector for the Supersei sales CRM. The agent types requests in plain language, and each step uses an ability that the connector's listing names.

**1. Finding stalled leads.** The agent asks, "Which of my leads have gone quiet?" and then asks to open the full timeline of one of them.

**2. Calling.** The next request is to phone that lead. The connector lets Claude place a call from the user's CRM number and log the outcome.

**3. Updating the record.** After the call, the agent asks to move the lead to the next pipeline stage, add a note and schedule a follow-up task. Creating or updating leads with custom fields and assigning owners can be requested in the same way.

**4. Messaging and booking.** The agent wants to send a WhatsApp recap and book a meeting. According to the listing, a single send shows its exact text first and a booking shows its exact slot first. An action on many leads at once follows another rule: bulk actions are prepared as drafts and need a confirmed count. Emailing a lead, moving a meeting and replying in the shared inbox are also available.

**5. Removing a duplicate.** The agent asks to delete a duplicate lead. The listing says deletes take two steps and that a deleted lead goes to a recycle bin.

**6. Checking progress.** Finally the agent asks for their own numbers for the day. Reports and forecasts can be read too.

The listing states that every change appears on the lead timeline with the user's name, so the stage move and the note from step 3 are recorded there under this agent's name.